RAG-powered AI coding tools embed an entire codebase and then retrieve the relevant chunks when a developer makes a query. Anthropic's May 14, 2026 article on Claude Code in large codebases argues that such systems can fail at large scale, because the embedding pipeline can't keep pace with active engineering teams. The index then shows the code as it was weeks, days or hours earlier. Retrieval may return a function renamed two weeks ago, or point to a module deleted in the last sprint, without any sign that the result is out of date.